**Computing Claude Code policy with a program at startup**

An administrator may want Claude Code's managed settings produced by a program at launch rather than written out in advance. Claude Code supports this by running an executable that the MDM policy or managed settings file names. If that policy or file is the source Claude Code selected and the program outputs a `managedSettings` object, the session takes its managed settings from that output alone. With a few exceptions, this also covers keys that are normally collected across all admin sources. The executable is called a `policyHelper`.